**Q: If I ask the Contact Manager for GoHighLevel plugin to retag a batch of contacts, it applies the change immediately, doesn't it?**

No. Bulk edits in Contact Manager for GoHighLevel, MakeBox AI's plugin in the Claude marketplace, are handled by the `change-many-contacts` skill, and that skill works in two steps. It shows the old and new values first, and it makes the changes after approval. The skill can add or remove tags, and it can change fields such as owner, city or source. Despite its name, it works on one GoHighLevel contact as well as on many, and the preview of old and new values and the approval step are described for both cases.